**Code walkthrough: sorting Compliance API 400 responses in TypeScript**

This function takes the status and parsed JSON body of a failed Claude Compliance API call and names the next step. It uses plain TypeScript and no SDK.

```typescript
type ErrorBody = {
  error: { type: string; message: string; details?: { error_code?: string } };
};

function nextStep(status: number, body: ErrorBody): string {
  if (status !== 400) return "handle-elsewhere";
  switch (body.error.details?.error_code) {
    case "transcript_page_read_limit_exceeded":
      return "do-not-resend-same-request";
    case "api_key_not_restricted_to_organization":
      return "create-new-key";
    default:
      return "fix-cause-in-message-then-resend";
  }
}
```

The opening test reads the status because status codes and `error.type` values are part of the API contract, while messages might be reworded. A few responses share both status and type, so the `switch` turns to `error.details.error_code`. Responses without a code are told apart by their message, which is why `details` is optional here.

The first case comes from the local session messages endpoint. Local sessions run on users' machines, and remote sessions run in the cloud. For a very large local session, a page of the transcript can be too large to read even though every parameter is valid, and the identical request must not be sent again.

The second case, of type `invalid_request_error`, affects a linked Claude Console organization with Enterprise Frontier Safeguards. It appears when the key was created before the Compliance API turned on for that organization alone, because such a key can cover every organization under the parent.

The default branch is the ordinary 400: a syntactically valid request with a rejected parameter or header, or an organization where the API is not enabled. Correct what the message names, then resend.